Four String values can be read, but not set, on the Terraform resource that enables a federation rule for a workspace in an Anthropic organization. They cover when the workspace was enabled (`created_at`), which actor enabled it, if known (`created_by_actor_id`), the workspace's tagged ID (`id`) and its display name (`workspace_name`). Together they form the read-only part of the schema for `anthropic_federation_rule_workspace` in the Anthropic Terraform provider, which is in public beta.